An organization can have the HIPAA configuration for Claude Code (local mode) and Cowork (local mode) left off at the time that configuration launched. For such an organization, it remains off until it gets applied. The Compliance API keeps a record of this deferral in its activity feed, which is read with `GET /v1/compliance/activities`. The entry to look for has the type `org_hipaa_claude_code_cowork_restrictions_deferred`.